Search access, training access and user-triggered access are three independent preferences that one Claude marketplace skill reviews. The review draws on four inputs, namely the owner's published-content policy, the robots.txt file, the providers' crawler docs and verified public access. The SEO Toolkit & AI Visibility - Automations.app plugin includes this skill, and its listing names it ai-crawler-policy-matrix.